# Practice Problems: Gateway Tool Names and `configs` Entries

On Amazon Bedrock, Claude Managed Agents (beta) gets its MCP tools from Amazon Bedrock AgentCore Gateway. A *target* is whatever sits behind the gateway, such as an AWS Lambda function or your own MCP server. In these problems, a Lambda target called `inventory` offers `count_stock` and `delete_item`. The agent's MCP toolset has `auto` as its default policy, under which a call can run without approval, wait for it, or be denied.

**1. What does the gateway call `delete_item`?**

`inventory___delete_item`. The pattern is `<target>___<tool>`, and the separator is three underscores.

**2. A `configs` (C#, Go: `Configs`) entry named `delete_item` sets `{"type": "always_ask"}`. Are deletions held for approval?**

Not reliably. An MCP entry applies only when its name exactly matches one in the gateway's tool list. This one lacks the target prefix, so the tool follows `default_config` (Java, PHP: `defaultConfig`; C#, Go: `DefaultConfig`), and under `auto` the call can run unapproved.

**3. The request succeeded and the entry appears on read-back. Does that prove it works?**

No. An unmatched name raises no error, and the entry is still displayed. A misnamed entry meant to disable a tool can likewise leave it enabled. The approval gap exists under `always_allow` as well as `auto`.

**4. An entry for `inventory___count_stock` shows `auto`. You change the toolset's policy to `always_ask` and send that entry back as read. Which policy applies?**

`auto`. An entry's policy overrides the toolset's, and a returned entry keeps its policy.

**5. The gateway gains a target and loses a tool. What needs doing?**

Check the entry names against the gateway's tool list again.